**What power does an Owner in our Claude organization have over Claude Approvals? I thought everything was controlled from GitHub.**

GitHub permissions decide who can edit a policy file, but the Owner role in the Claude organization has controls of its own. An Owner can pick another config repository, which is the repository that sets the organization's Approvals rules, or turn off the organization policy.

An Owner can also turn off Claude Approvals at three scopes: for a GitHub organization, for a repository whose **Edit** dialog shows **Claude Approvals**, or for the whole Claude organization. Count Claude organization Owners among the people who can loosen your review requirements, along with GitHub repository admins, who can stop requiring the check in a repository's own branch rules.